A seat pool in Claude for government is the set of purchased seats on a billing account that a tenant administrator divides among the organizations funded by that account. Not every organization depends on one. An organization that creates its own seat tiers, the categories that seats belong to, doesn't need a pool.